A language-learning app sends quick vocabulary checks to `claude-haiku-4-5-20251001` and essay feedback to `claude-opus-5-6`. Its developer wants one logging step for both and asks whether the older model is covered.

The tool is Anthropic SDK middleware, a hook that runs code before each request is sent and after each response arrives. Both of the app's models support it. The supported models are:

- Fable: `claude-fable-5-2`, `claude-fable-5-1`, `claude-fable-5`
- Mythos: `claude-mythos-5-2`, `claude-mythos-5-1`, `claude-mythos-5`, `claude-mythos-preview`
- Opus: `claude-opus-5-6`, `claude-opus-5-5`, `claude-opus-5`, `claude-opus-4-8`, `claude-opus-4-7`, `claude-opus-4-6`, `claude-opus-4-5-20251101`
- Sonnet: `claude-sonnet-5-6`, `claude-sonnet-5-5`, `claude-sonnet-5`, `claude-sonnet-4-6`
- Haiku: `claude-haiku-5-5`, `claude-haiku-4-5-20251001`

In the Python SDK, the developer writes a `logging_middleware` function and registers it once with `Anthropic(middleware=[logging_middleware])`.